**Did Anthropic check its SWE-bench Pro cost comparisons for training contamination, and did any ranking flip?**

It checked, and none flipped. Because SWE-bench Pro is public, models can reproduce parts of its tasks from training, an effect called recall. A model judge found strong signs of recall on some problems, so Anthropic recounted its cost and score comparisons for Claude models with those problems removed. Each comparison pointed the same way as before, and each tie remained a tie. Score gaps shifted by less than 2 points, and no cost ratio changed by more than 11% of its value.

One limit remains: models might also have seen the problems that the judge didn't flag, so the recount doesn't rule out an effect of recall.